Access to self-hosted Claude Managed Agents has to be requested, and the way to request it is to contact your Anthropic account team. Access is held by a Claude Console organization. Someone who belongs to an organization that already has it can sign in to the Claude Console at https://platform.claude.com and switch to that organization.